You cannot learn whether an organization exists from a 404 Not Found when reading its enforced settings through the Compliance API. An ID that isn't a valid UUID looks the same as an unknown organization, one beyond your parent's tree, or a parent that lacks access to the endpoint. This uniform answer comes from the effective organization settings endpoint, whose `{org_uuid}` in `GET /v1/compliance/organizations/{org_uuid}/settings` must identify a linked organization and never the parent.